The `anthropic-beta` header is not required for any current version of the Claude API code execution tool. That holds for `code_execution_20250825`, `code_execution_20260120` and `code_execution_20260521`. The legacy code execution beta headers remain valid opt-ins. This Python SDK call uses the tool with no beta header:

```python
client = anthropic.Anthropic()

response = client.messages.create(
    model="claude-opus-5-6",
    max_tokens=4096,
    messages=[{"role": "user", "content": "Use the code execution tool to calculate the mean of [1, 2, 3, 4, 5]"}],
    tools=[{"type": "code_execution_20250825", "name": "code_execution"}],
)
```